**I'm creating agents through the SDK against our self-hosted Claude Managed Agents server, and I can't find `auth` or `agent_token_header` on the MCP server entry. Am I looking in the wrong place?**

No, the SDK lacks both fields. They tell your server to send an agent identity token, a short-lived JWT naming the agent, to an MCP server, and you have two ways to set them from code:

- Add the field to the MCP server entry as an extra field.
- Send the request as plain JSON.

The Python, TypeScript, Go, Java, PHP and Ruby SDK pages explain how to send extra fields. Some of them demonstrate it only at a request's top level and not within a list entry. If yours does, pass `mcp_servers` itself as the extra field, sending the complete list with `auth` or `agent_token_header` inside the entry.